`onboard-app` is one of the skills in the Eksplane plugin, which is listed in the Claude marketplace. It prepares an application to run on the Eksplane AWS/EKS platform. The preparation covers the Dockerfile, the workload Helm chart and its values, the ECR repository, and the paired CodeBuild image/release projects in `app_deploy`.